**The main repo clones fine through Anthropic's git proxy, but our private submodule gets no credentials. It's on github.com too, so shouldn't it just work?**

Being on the same host isn't enough. On a Claude Code self-hosted runner (public beta, Team and Enterprise plans), the Anthropic git proxy supplies git credentials only for repositories that are part of the session. A private submodule, a dependency that your package manager fetches with git, or a plugin marketplace in another repository gets no credential from Anthropic.

Ask the people who create sessions to add every repository a session needs when they create it. Cloud scheduled tasks follow the same rule: each run is a session with the task's repositories, so each task's owner must add every repository its runs need.